In the Claude API's web fetch tool, `url_not_allowed` means a rule blocked the URL. The rule may be domain filtering, which includes your organization's settings. It may instead be an Anthropic-side restriction, with examples that include private addresses, `robots.txt`, and URLs that appear to hold a credential you did not provide. Because one code covers all of these causes, check both your domain filters and the nature of the address when diagnosing it.